**Am I right that the next-step options at the end of a gap-surfacer run are meant to be tailored, not the same fixed list each time?**

Yes. The gap-surfacer skill in Anthropic's regulatory-legal plugin tells Claude to end with a next-steps decision tree, following the `## Outputs` heading in the plugin's CLAUDE.md, and to customize the options to what the skill just produced. There are five default branches: draft the X, escalate, get more facts, watch and wait, and something else. The skill describes them as "a starting point, not a lock-in." Claude's job is to lay out the tree, and choosing a branch is left to the lawyer.